Players of an interactive detective story close the app and return days later, so its developer saves each conversation. With automatic summarizing enabled, she wonders how the summary reaches the next request: through Claude's side, or through her own saved messages?

It travels through her messages. Under threshold compaction (beta, Messages API, `compact_20260112`, header `compact-2026-01-12`), the summary is written on the server, and the results are returned and round-tripped statelessly through the API response. The summary arrives as a `compaction` block, the app appends the response to its messages, and the block goes back with the next request. Her saved history should therefore include that block. Threshold compaction is also eligible for zero data retention (ZDR), with the exception that restrictions apply to Covered Models.